**I pictured Agent Skills as whole documents glued onto my system prompt. Where in the context window do the instructions end up?**

They end up in the conversation, and only when needed. From top to bottom, the context window holds:

1. The agent's core system prompt.
2. A short snippet from each Skill, appended to the system prompt, for Skills such as bigquery, docx, nda-review, pdf, pptx and xlsx.
3. The conversation, in order.

A Skill's full instructions live in its `SKILL.md` file. With a model that supports Skills, such as `claude-opus-5-5`, Claude first decides to read that file and makes a Bash tool call. The file's contents come back as the stdout of the tool result, placed after the user message that prompted the read.